A backend developer is asked to supply everything the desktop team needs so that their Windows app can join and host Zoom meetings. She wants the complete list before writing her service.

The Meeting SDK Windows runbook in the partner-built Zoom plugin for Claude, kept in Anthropic's knowledge-work-plugins repository, names the required credentials. First come the Meeting SDK app credentials, a Client ID and Client Secret. Second is a Meeting SDK signature/JWT, which the runbook says is backend-generated, so producing it is her job. Third are the meeting identifiers: `meetingNumber` and the password. Finally, a ZAK is the additional credential for host start flows when needed. When the desktop team's app starts a meeting as host, she checks whether that flow needs a ZAK alongside the other items.